**Can an automated grader judge matters of taste?**

Quality that depends on judgment, rather than on a count of covered items, can still be graded automatically, provided someone spells out where the bar sits. The written standard is what makes this possible, because the checking agent needs criteria it can act on. In Claude Managed Agents (beta), you write that standard as the rubric of an Outcome, and the Outcomes grader holds the writer agent's work to it on each pass, sending the work back for revision up to a cap you set.